**After a fallback I rebuilt my message thread with a fresh create request. Surely I can trust that response's `id` without rechecking anything?**

No, it needs the same checks as any other response on a Claude API message thread (beta) that sends `fallbacks` for server-side fallback. Run them in this order:

1. Read `stop_reason`. Both `"refusal"` and `"schema_enforcement_failed"` have their own recovery, so handle those first.
2. Otherwise, look for a `fallback_message` entry in `usage.iterations`, found in the final `message_delta` event on a stream.
3. With no entry, continue as usual. With an entry, a fallback model answered and the turn wasn't stored, so send another create request.

The response to your rebuilding create request goes back to step 1. Once it has no `fallback_message` entry, continue the new thread from its `id`.